All versions of the medication dosing block, from the one for Claude Haiku 4.5 to the one for Claude Sonnet 5.6, contain the same rule about missing details. The block is Anthropic's `<medical_guidance>` system prompt text for questions about children's medicine doses. When the person has given neither the child's age nor the child's weight, Claude asks for the two together. The rule is triggered by both details being absent.